The back-end developer of a language-tutoring service wants her Python server to submit login parameters straight to Claude, so that they stay out of the redirect link. She looked for an SDK method and found none.

No SDK covers `auth.claude.com`, so in Sign in with Claude (beta) this is a plain HTTP call. It is a pushed authorization request: a JSON POST to `https://auth.claude.com/v1/oauth/par`.

```python
import httpx

AUTH = "https://auth.claude.com"

response = httpx.post(
    f"{AUTH}/v1/oauth/par",
    json={
        "response_type": "code",
        "client_id": CLIENT_ID,
        "redirect_uri": REDIRECT_URI,
        "scope": "openid email",
        "state": state,
        "nonce": nonce,
        "code_challenge": code_challenge,
        "code_challenge_method": "S256",
        "client_assertion_type": JWT_BEARER,
        "client_assertion": client_assertion(),
    },
)
```

`CLIENT_ID` and `REDIRECT_URI` are the app's own values, and `JWT_BEARER` holds the assertion type. The `client_assertion()` function returns the short-lived JWT from her identity provider. The response supplies a `request_uri` for the browser redirect.